`examples/run1-webshop/ONCALL.md` is a file in Anthropic's GitHub repository anthropics/oncall-kit. It is a fictional example of a completed standing on-call policy, written for the checkout and payments channel, `#checkout-oncall`, of a made-up web shop. The thresholds, team names and dates in it are illustrative and describe no real company. The example run it belongs to is deliberately not about CI, to show that the kit discovers a team's own failure classes rather than assuming CI's.